With the `read:plugins` scope, `GET /v1/organizations/plugins/{plugin_id}/shares` shows the shares of a plugin, meaning the people its owning member has shared it with. The Claude Enterprise Plugins API treats shares as read-only, so they can be listed but not changed. Shares exist only on member-owned plugins: asking about an organization-owned plugin returns `404`, whereas a member-owned plugin that its owner has not shared returns an empty list.